**`file_not_downloadable` in the Claude Files API**

`file_not_downloadable` is an error code that the Claude Files API returns with HTTP status 400. It means the file in question has `downloadable: false`.

```
error_code: "file_not_downloadable"
```

Only files generated by a tool can be downloaded from the Files API. The code execution tool is one example of such a tool.